**Does `scopeId` give me just the agent's outputs? And is it the only thing the request needs? (Java, Managed Agents.)**

No on both counts. In the Anthropic Java SDK, `.scopeId(session.id())` on `FileListParams.builder()` narrows the listing to a single Claude Managed Agents session, and the request also names the beta `managed-agents-2026-04-01` through `.addBeta(...)`:

```java
var page = client.beta().files().list(FileListParams.builder()
    .scopeId(session.id())
    .addBeta("managed-agents-2026-04-01")
    .build());
for (var entry : page.autoPager()) {
    if (!entry.downloadable().orElse(false)) continue;
    System.out.println(entry.id() + " " + entry.filename());
}
```

What comes back is a mix: the session's output files sit next to the files you mounted into it yourself. Test `downloadable()` on each entry before you try to download it.